`data_residency` is the nested attribute that holds a Workspace's data residency configuration in the Anthropic Terraform provider's `anthropic_beta_workspaces` data source. It has three read-only fields. `allowed_inference_geos` is a list of permitted inference geo values; the API value "unrestricted", meaning that all geos are allowed, appears here as the one-element list `["unrestricted"]`. `default_inference_geo` is "global" or "us" and is applied when requests omit the parameter. `workspace_geo` is the geographic region for workspace data storage. Its only available value is "us", and it is immutable after creation.